# Walkthrough: what do the identity provider's groups grant in Claude Enterprise?

An IT engineer wants a table of every group that the identity provider provisioned into Claude Enterprise, with the custom roles on each. The Admin API supplies it in four stages, using a key with `read:rbac_groups` for groups and `read:members` for custom roles.

**Collect the groups.** `GET /v1/organizations/rbac_groups` pages with an opaque cursor, as custom-role lists do. The engineer copies `next_page` from the first response into the `page` parameter of the second request without altering it, and repeats until `next_page` is `null`.

**Filter by origin.** Every group has a `source_type`. Groups marked `scim` came from the identity provider and stay in the table. Groups marked `direct` were created in claude.ai and are dropped.

**Check `role_ids`.** This field lists the IDs of the custom roles attached to a group. Three groups remain:

| Group | `role_ids` | Action |
| --- | --- | --- |
| Engineering | two IDs | Resolve both. |
| Interns | `[]` | Record no roles. |
| Sales | `null` | Fetch the group again. |

Sales is not empty. A `null` signals that role data was temporarily unavailable, and only a retry separates that degraded read from a group that has no roles.

**Resolve the IDs.** The custom role endpoints, `GET /v1/organizations/rbac_roles/{rbac_role_id}` and its `/permissions` path, turn each ID into a name and a set of permissions. One of Engineering's two IDs resolves, and the other returns 404. Groups are shared across the parent organization while role catalogs are kept for each organization, so a role owned by a sibling organization returns 404 for this key. The engineer lists that ID as unresolved instead of assuming the role was deleted.